**Resent create failed with a different error**

I resent a Create a plugin request in the Claude Platform Plugins API to see if my first attempt was stored. I expected success or `409 plugin_name_taken`, but got something else. How do I handle that?

**Answer:** Apply the general failed-upload rules for the status that you received:

- `400`, `401`, `403`, or `413`: this request was not stored. Fix the cause.
- `429`: not stored. Wait for `retry-after`, then resend.
- Another `409`: almost never stored. Follow the endpoint's failure table.
- `404`: almost never stored. Check your IDs and other causes, and treat it as a `5xx` if none fits.
- `503` with `registration_pending`: stored. Run the registration again.
- Any other `5xx` or no response: possibly stored, so check again.

Each rule describes one request, and SDK retries can send several.